**`compaction_too_many_tool_references` in the Claude Messages API**

`compaction_too_many_tool_references` is an error code that the Claude Messages API returns with HTTP status 400. It signals that the conversation references more distinct tools than a `compaction` block can record. The accompanying `details` is a `CompactionTooManyToolReferencesErrorDetails` object with a single field:

```
error_code: "compaction_too_many_tool_references"
```